A pottery studio's kiln software has a drop-down list of firing programs and a thin scrollbar beside the temperature schedule. The agent, running Claude Opus 5.5, keeps closing the list before it picks an entry. The developer is considering custom code for pointer timing.

A prompt change comes first. With the Claude API's computer use tool (`computer_toolset_20260801`), some UI elements, dropdowns and scrollbars among them, can be tricky for supported models like Claude Opus 5.5 to operate with mouse movements. The recommended workaround is to prompt the model to use keyboard shortcuts:

```text
In the kiln program, use keyboard shortcuts rather than the mouse for dropdowns and scrolling. Press Tab to move between fields and Return to confirm.
```

Those presses arrive through the toolset's `key` member, with inputs such as `{"text": "Return"}`, which the application runs like any other call.